**`NewToolRunner` and `RunToCompletion` in the Anthropic Go SDK**

`client.Beta.Messages.NewToolRunner` creates the beta tool runner that automates Claude's tool-use loop. It takes a slice of `anthropic.BetaTool` first, then an `anthropic.BetaToolRunnerParams` holding `BetaMessageNewParams`. `runner.RunToCompletion(ctx)` returns the final message and an error. The tools `getWeather` and `calculateSum` are defined elsewhere.

```go
client := anthropic.NewClient()
ctx := context.Background()
runner := client.Beta.Messages.NewToolRunner(
	[]anthropic.BetaTool{getWeather, calculateSum},
	anthropic.BetaToolRunnerParams{
		BetaMessageNewParams: anthropic.BetaMessageNewParams{
			Model:     anthropic.ModelClaudeOpus5_6,
			MaxTokens: 1024,
			Messages: []anthropic.BetaMessageParam{
				anthropic.NewBetaUserMessage(anthropic.NewBetaTextBlock("What's 15 + 27?")),
			},
		},
	},
)
finalMessage, err := runner.RunToCompletion(ctx)
```